# Design note: handling results in a long-running streaming session

**Context.** Our chat front end uses the Python Agent SDK (`claude-agent-sdk`) in streaming input mode, so one session yields many `ResultMessage` objects. Some turns start from the user's prompt and others from background-task notifications.

**Attribution.** We require SDK 0.2.137 or later for the `origin` field, which describes the user message that triggered the turn. Our own prompts produce `None` or `{"kind": "human"}`. A background-task notification produces `origin["kind"] == "task-notification"`.

**Rejected idea: hide every notification result.** Filtering on `kind` alone loses content. If the user sends a message while a notification turn is running tools, Claude's answer to that message can arrive in the notification turn's result.

**Batches.** Claude Code can answer several notifications in one turn when the tasks finish close together. The SDK still delivers one result per notification, in order, each with kind `"task-notification"`. All but the final one have `num_turns` of `0` and an empty `result`. We skip only those placeholders:

```python
def is_placeholder(message):
    origin = message.origin
    return (
        origin is not None
        and origin["kind"] == "task-notification"
        and message.num_turns == 0
        and not message.result
    )
```

**Cost display.** `total_cost_usd` and `model_usage` accumulate across turns in this mode, so the display overwrites its figure with the newest result. Adding results together would count earlier turns again. A call that resumes a session also includes totals restored from that session's earlier calls.

**Why not `usage`?** That dict behaves differently: its values are per-turn in streaming input mode. Its keys (`input_tokens`, `output_tokens`, `cache_creation_input_tokens`, `cache_read_input_tokens`) cover only the main agent loop and exclude subagents and other nested or auxiliary model calls. We use `model_usage`, which is the preferred field for token and cost accounting.